**`claude daemon stop --any --keep-workers`**

`claude daemon stop --any --keep-workers` stops the Claude Code supervisor, the process that runs background sessions, and `--keep-workers` keeps those sessions running through the restart. Use it when attaching, peeking at a session in agent view (research preview), or `claude logs` reports that the background service did not respond, which means the supervisor has likely stalled. Then start a new supervisor:

```bash
claude daemon stop --any --keep-workers
claude agents
```

On macOS and Linux, run the second command within about a minute of the old supervisor ending, or the sessions stop.